# Decision Guide: Should the Price Target Move?

A price target is the share price that an analyst's valuation points to. The earnings-analysis skill in the earnings-reviewer plugin (Anthropic's financial-services repository) reaches a draft decision on it through Steps 9 and 10 of its earnings update workflow. The result is work product staged for human sign-off, not investment advice.

**First, revise the estimates (Step 9).** Update the current year's remaining quarters, the following year and potentially the year after that. Show the revisions in this shape, repeated for each fiscal year:

```
                        Old Est     New Est     Change      Reason
FY2024E Revenue         $XX.XB      $XX.XB      +X.X%      [Brief reason]
FY2024E EBITDA          $X.XB       $X.XB       +X.X%      [Brief reason]
FY2024E EPS             $X.XX       $X.XX       +X.X%      [Brief reason]
```

**Second, revalue the company (Step 10).** Recalculate the DCF (discounted cash flow valuation) with the updated cash flows. Refresh comparable company multiples if the peer group has reported. Then determine a new fair value.

**Third, apply the rule of thumb.**

- Did estimates change by more than 5%? The price target usually changes.
- Did they change by less than 5%? The target may be maintained.
- Did the thesis strengthen or weaken? The target may change even with no estimate change.

**Finally, show the reasoning in charts.** Two required charts bear directly on this decision: an estimate revision bar chart of old versus new fiscal-year estimates, and a valuation chart of P/E or EV/EBITDA showing the historical range, the current multiple and the fair value multiple. Also required are revenue by segment/geography (stacked bar or table, current quarter versus a year earlier, with growth rates) and a beat/miss summary (waterfall or table of what drove variance from estimates). If space allows, add peer comparison (if peers have reported), guidance versus Street estimates, cash flow metrics and notable balance sheet highlights.